Claude Tag Bundles carry GitHub repository access into Slack: in every place where a Bundle is attached, the access that it grants is in effect. The Claude Tag API, in beta and restricted to Claude Enterprise organizations, lets your own systems manage which repositories a Bundle holds. The reason to manage them that way is to let Claude work with each team's code from Slack.